Uploading a file and sending a file are separate operations in the Zoom Team Chat API, and each has its own write scope. The OAuth reference in the Zoom plugin (`anthropics/knowledge-work-plugins`) shows four file endpoints, each with a plain granular scope and an `:admin` counterpart. Looking up file info takes `team_chat:read:file`, and deleting a chat file takes `team_chat:delete:file`. An upload takes `team_chat:write:files`, whereas sending a chat file takes `team_chat:write:message_files`.